**Visual tasks that Claude Opus 5 handles well**

Vision in Claude Opus 5 covers two areas of strength. The first is understanding charts, documents, and diagrams. The second is visual replication of UIs and frontends. These are improvements relative to Claude Opus 4.8, so any prompt-side vision workaround tuned for a prior model deserves re-validation. Such workarounds might no longer be needed once the application runs on Claude Opus 5.